**Prerequisites for Claude Code's example end-to-end test script**

The example test script for a Claude Code self-hosted environment (public beta, Team and Enterprise plans) runs on the same machine as the test runner. That machine needs:

- A git checkout of the repository the session should work in, from which you run the script.
- A runner started with the capture Stop hook installed and `E2E_REPLY_DIR` exported. The hook writes each turn's final reply into that directory.
- A claude.ai account sign-in through `claude auth login`. API keys aren't accepted.
- `jq` installed.

The script's `--environment` and `--ref` flags also require Claude Code v2.1.224 or later.